**How a Nonprofit Can Prepare to Host a Claude Corps Fellow**

Claude Corps, a program from Anthropic, embeds AI-trained fellows who are early in their careers inside mission-driven nonprofits. A nonprofit considering the role of host organization can work through these steps.

1. **Check the format against your situation.** The fellowship is fully funded and runs for 12 months. Fellows work full-time, in person, and on real projects, so consider which of your projects would suit that arrangement.

2. **Decide who would supervise.** Anthropic asks each host to name a fellow supervisor.

3. **Review your systems.** Providing systems access is another of the things asked of hosts.

4. **Expect to join other hosts.** Host organizations are asked to take part in the host community of practice.

5. **Think past the twelfth month.** Hosts are asked to develop a plan for sustaining the work beyond the fellowship year.

6. **Watch the webinar.** Anthropic's on-demand session, "Claude Corps: How to Become a Host Organization," is a walkthrough of what hosting a fellow looks like. It explains how to apply, describes what Anthropic and CodePath will provide to hosts, and sets out what hosts are asked to do. Its agenda also has an open Q&A on hosting, project and application questions.

Steps 2 through 5 match the four commitments that Anthropic lists when it describes what it takes to be a great host.